**Plugins in Claude Code**

On October 9, 2025, Anthropic announced plugin support in Claude Code and opened it as a public beta to all Claude Code users. A plugin is a custom collection of slash commands, agents, MCP servers, and hooks that installs with a single command.

Each of those pieces was already an extension point, meaning a way for users to customize their experience with Claude Code. Anthropic explained that as it rolled the extension points out, it saw users assemble increasingly powerful setups and want to pass them along to teammates and the broader community. Plugins were built to make that sharing easier.

Anthropic describes a plugin as a lightweight package, and it can hold any combination of four kinds of component:

- **Slash commands** are custom shortcuts for operations that a developer performs frequently.
- **Subagents** are purpose-built agents for specialized development tasks.
- **MCP servers** connect Claude Code to tools and data sources through the Model Context Protocol.
- **Hooks** customize how Claude Code behaves at key points in its workflow.

Since any combination is allowed, a plugin does not need to include all four kinds.

Installed plugins are not meant to stay active permanently. They are designed to toggle on and off, so that a user enables one when a specific capability is needed and disables it when it is not. The stated purpose of switching unneeded plugins off is to reduce system prompt context and complexity.